Under "Your own CA", the certificate option where you create the certificate authority (CA) for a Claude Enterprise MCP tunnel and give it to the stack's setup component, the CA is valid for 5 years. The OpenSSL command that creates it sets this with `-days 1825`. You don't run the CA to its last day: replace it while its expiry is still more than 90 days away.